The `content` array of a user message in the Claude Messages API can hold several `tool_result` blocks, each one the output of a tool call that Claude requested with a `tool_use` block. Parallel tool use, where Claude calls multiple tools in one response, keeps working when that array collects every result for the preceding assistant turn. Two calls get one reply containing two results, never two replies.

```json
[
  {"role": "assistant", "content": [tool_use_1, tool_use_2]},
  {"role": "user", "content": [tool_result_1, tool_result_2]}
]
```